**When fast mode on Claude Opus 4.6 was being wound down, was jumping to the newest model the only way to keep the speed?**

No, there were two recommended destinations: fast mode for Claude Opus 4.8 or fast mode for Claude Opus 4.7. Fast mode is the option for faster output token generation at premium pricing.

The deprecation of fast mode for Claude Opus 4.6 was announced on May 28, 2026, with removal set for approximately 30 days after launch. Teams choosing Claude Opus 4.8 had one condition to note: its fast mode was a research preview available on the Claude API only.